Licenses were bought months ago, yet a training manager sees most staff ignoring the new AI tools and wonders what stands in the way. Eric Pace, Head of AI at Cox Communications, was asked a similar question about his company's 15,000 colleagues in Anthropic's June 25, 2026 Q&A. He named literacy as the first barrier and leadership support as the second. In his view, adoption falls short unless leaders talk about AI, use it, and demonstrate publicly that it is okay, and that the tools are "not here to take jobs but to amplify the work people do." Pace said that without president Mark Greatrex standing up and showing the company was behind it, selling the value proposition internally would be very hard.